A new hire at a publishing house copies an API key from a teammate's project to list the Slack workspaces where Claude is set up. The first call to the Claude Tag API comes back with status `403`, the code `organization_level_scoped_api_key_required`, and this message:

```text
this API takes a scoped API key that is bound at the organization level
```

The problem is the kind of key. The Claude Tag API, a beta available only to Claude Enterprise organizations, takes an Enterprise Admin API key that belongs to the organization as a whole, and the borrowed key isn't one. The person to ask for such a key is the organization's primary owner. Once the developer has it, it goes in the `x-api-key` header, alongside `anthropic-beta: experimental-claude-tag-2026-10-21`.